# Lecture notes: three trust questions in an MCP tunnel

The Claude Enterprise MCP tunnel stack answers three separate questions about outbound connections, each with its own settings.

## 1. Is this address acceptable?

`mcp-proxy`, the component that connects to your MCP servers, validates each server's IP address. This check is its defense against server-side request forgery. Two configurations cancel the defense: `0.0.0.0/0` in `upstream.allowed_ips`, and `disable_ip_validation`. Neither is a proper response to an `IP validation failed` log line.

## 2. Is this certificate trusted?

Every `https://` route requires one of two settings:

- `upstream.tls.ca_file`, the path of a CA bundle that you mount in the proxy's container. It has no default.
- `upstream.tls.include_system_cas: true`, which accepts public CAs along with any CA added to the image. It starts out `false`.

## 3. May this pod send traffic there?

On Helm, this value limits the tunnel pods' egress, provided that the network plugin enforces NetworkPolicy:

```yaml
networkPolicy:
  egress:
    enabled: true
```

With no entries in `networkPolicy.egress.mcpServers`, all pods in the release's namespace are reachable. Adding one entry ends that allowance, and from then on you list every routed server, in that namespace or elsewhere.

A cluster with default-deny egress needs further rules, written by you, for the chart's other pods. Select them by the `app.kubernetes.io/component` label. Pods labeled `cert-renew` need DNS and the Kubernetes API server. Pods labeled `setup` need those two and also either `api.anthropic.com` on port 443 or your forward proxy.